**Q: What do I need to put in the prompt when asking Claude to plan my week?**

Include three things: the dates to analyze, where Claude should search, and the format of the output document. For the search location, you might name the Outlook calendar and inbox available through the Microsoft 365 connector, the link between Claude and your Microsoft 365 workspace. A request covering all three could read: "Plan October 21-25. Using my M365 connector, check my Outlook calendar for meetings that need prep and my inbox for anyone waiting on me. Create an overview document with must-dos, daily structure, deep-work blocks, and email triage of high-priority versus can-wait."